**I was under the impression that Voyage AI only alters the search query, and that my corpus passages get embedded exactly as I send them. True?**

Not when you mark them as documents, which you should do for retrieval. Passing `input_type="document"` makes Voyage AI put `"Represent the document for retrieval: "` ahead of each passage before computing its embedding. A passage that begins "Apple's conference call to discuss fourth fiscal quarter results..." is embedded as "Represent the document for retrieval: Apple's conference call to discuss fourth fiscal quarter results...".

The same parameter exists in the HTTP API:

```bash
curl https://ai.mongodb.com/v1/embeddings \
  -H "Content-Type: application/json" \
  -H "Authorization: Bearer $VOYAGE_API_KEY" \
  -d '{
    "input": ["Sample text 1", "Sample text 2"],
    "model": "voyage-4",
    "input_type": "document"
  }'
```

Queries have their own prompt, applied with `input_type="query"`.